**Cloud-hosted traffic: where do enrollment links come from?**

*Chatty question:* So, we reach Claude through a cloud platform, and Anthropic told us our end customers apply directly for zero data retention (ZDR) on Covered Models. I figured I'd have our admin accept the terms today and then generate the application links from the cloud side. Sound right?

*Answer:* Two corrections. Contact your Anthropic account team before accepting the Platform Zero Data Retention terms in the Verification Portal, because they might need to set up access first. Also, user profiles (one record per end customer) and enrollment links (the links customers apply from) are still created from an organization on the Claude API, even though you serve traffic through a cloud platform.